You don't have to wait for the publishing dialog box to get the DNS record for a Sign in with Claude OAuth app (beta). Fetching it early helps, since DNS updates may take as long as 48 hours. The record is a TXT record that goes into your domain's DNS settings and shows that you control the domain. During submission, you click **Check**, then **Continue** after the domain is marked **Proven**. The early source is in the checklist on the app's page in the Claude Console: the **Prove your domain** step.